**`CLAUDE_STREAM_IDLE_TIMEOUT_MS`: choosing a value for long thinking**

`CLAUDE_STREAM_IDLE_TIMEOUT_MS` is the Claude Code environment variable to raise when turns behind a Claude apps gateway fail after long thinking. While Claude thinks, the stream carries only pings, and Claude Code ends it once the wait runs too long. Choose a value that holds the stream open through the longest thinking pause your developers hit. When that length is unknown, `1800000` is the starting point. The administrator sets the variable in a gateway policy in `gateway.yaml`. How long a given value lasts depends on whether the upstream is `provider: anthropic`.